`internalAccount` is the TRES MCP GraphQL API query that resolves a wallet address to a TRES internal account ID. The address is passed as `identifier`, and each entry in `results` can return `id`, `name`, `identifier` and `parentPlatform`. The returned `id` is what platform settings mutations take as `internalAccountId`.

```graphql
query {
  internalAccount(identifier: "0x1887fa9edadeab7562b01cc3f4fa246ace2c3cdd") {
    results {
      id
      name
      identifier
      parentPlatform
    }
  }
}
```